**What event types will I see when I stream from the beta Claude Messages API?**

I'm writing my own stream parser for `POST /v1/messages` and need to know which `type` values to switch on.

**Answer:** There are six stream event types. Three describe the message as a whole: `message_start`, `message_delta` and `message_stop`. The other three describe an individual content block, meaning one piece of the response such as text or a tool call: `content_block_start`, `content_block_delta` and `content_block_stop`.

Each of the three content block events carries a numeric `index`, which tells your parser which block the event belongs to. A stop event for the block at index 0 looks like this:

```json
{"type": "content_block_stop", "index": 0}
```